**Q: Gateway on a declared network block, `HTTPS_PROXY` set company-wide, Claude Code `/login` fails. Fix?**

Exempt the gateway from the proxy. When a Claude apps gateway lives on a block declared in the `gatewayInternalNetworks` managed setting, Claude Code verifies it over a direct connection and won't do that check through an HTTP proxy. If `HTTPS_PROXY` or `HTTP_PROXY` applies to the gateway host, `/login` stops with this message:

```
<host> is on the declared network <block>, which Claude Code checks over a direct connection, not through an HTTP proxy
```

Add the `NO_PROXY` entry that the message names on the developer's machine.